**Missing keys and unknown keys when configuring the Claude beta browser toolset**

Leaving a tool out of the configuration for `browser_toolset_20260801` is allowed: that tool simply keeps its defaults. Adding a key that names no member tool is not allowed and gets rejected, because the fields cover this toolset version's full list of members and nothing beyond it. Any real member name is valid. The Claude beta Messages API applies these rules to the `BetaBrowserToolsetConfigs` object.